On Microsoft Foundry, a developer who plans to reuse one large PDF across many Claude requests would normally upload it with the Files API and reference it by `file_id`. That plan depends on the type of deployment. PDF support is stable on the platform, yet `file_id` sources need a particular deployment there, the kind called Hosted on Anthropic.